**Claude invents or omits values in structured outputs**

*My inputs don't always contain every field I extract. I assumed making those fields optional was the right move, but some get skipped even when the data is there. What's the better design?*

Keep the property required, and let it be `null` when your input might have no value for it. This addresses two problems in Claude structured outputs:

- Without `null` allowed, Claude might make up a value that the input lacks.
- With an optional property, Claude might skip it even though the input has a value.

If you extract a company name that only some messages mention, list it under `required` and allow `null` for it.